**Empty skill entries and uncategorized failures in Claude for Microsoft 365**

Each admin-provisioned skill that a bootstrap endpoint returns to the Claude for Microsoft 365 add-in needs inline `content` or a `url`. With both fields absent or empty, the skill fails to load, and the `Bootstrap skill failed to load` warning record sent to the OpenTelemetry collector gives `spec has neither content nor url` as its `reason`. Failures that fit none of the named categories, invalid base64 in `content` being one example, are reported as `other_error`. To learn which error occurred in that case, read its name from `exception.type`.